Given only a meeting number and a passcode, a freelance programmer building a note-taking bot for a client needs it to enter the Zoom call without signing in to an account. The join example in the zoom-meeting-sdk-windows skill, which covers the Zoom Meeting SDK for Windows, handles this case. He sets the user type to `SDK_UT_WITHOUT_LOGIN`, takes a reference to the matching parameter structure inside `JoinParam`, and fills five fields.

```cpp
JoinParam joinParam;
joinParam.userType = SDK_UT_WITHOUT_LOGIN;

JoinParam4WithoutLogin& params = joinParam.param.withoutloginuserJoin;
params.meetingNumber = meetingNumber;
params.userName = L"Bot User";
params.psw = password.c_str();
params.isVideoOff = false;
params.isAudioOff = false;
```

In the example the meeting number reaches the function as a `UINT64`, the user name is a wide string, and the password is a `std::wstring` passed through `c_str()`. The finished `joinParam` then goes to `meetingService->Join(joinParam)`.